After a refactor of the login link on a chess-club ladder site, the callback route's logs go silent. No codes arrive, and no errors arrive either. Players report seeing an error page after pressing the Claude button.

The site uses signing in with Claude, a Beta Service whose parameters and behavior can change. When a standard authorization request to `https://auth.claude.com/oauth/authorize` has a missing or invalid parameter, the person sees an error page and isn't redirected back to the app. The callback route never runs, so error handling there can't catch the problem.

The request has to be fixed in the app's code, so the developer should inspect the authorization URL that the refactor now builds. An error page with no redirect also appears when the request asks for a scope that isn't allowed for the app, so the scopes need a check too.